**Q: I built several recurring jobs in Dispatch a while back. Should I recreate all of them before Dispatch goes away?**

Check first, because some may not need it. Legacy scheduled tasks that you created in Dispatch in Claude Cowork fall into two groups. Those still on your computer stop running when Dispatch turns off for your account. Those that already moved to the cloud keep running.

Look through your scheduled tasks before setting one up again, so that you rebuild only what actually stops. The Claude support article "What happened to Dispatch in Claude Cowork" (https://support.claude.com/en/articles/13947068) covers what you can keep.